**Decision guide: three questions to settle before keeping a product on Claude Opus 5**

Claude Opus 5 (`claude-opus-5` on the Claude API) was released on July 24, 2026. It is still available but is now a legacy model, and Anthropic suggests considering a move to Claude Opus 5.6. A team weighing whether to stay usually needs three kinds of evidence, and each comes from a different publication.

**How long can we count on the model?** Go to the Claude Platform page "Model deprecations" at https://platform.claude.com/docs/en/about-claude/model-deprecations. It covers every Claude model, giving each one's lifecycle status and retirement commitment, so the same page answers the question for Claude Opus 5 and for any candidate replacement. For Claude Opus 5, retirement comes no sooner than July 24, 2027.

**How was the model evaluated for safety?** Read the system card, the document in which Anthropic reports the safety evaluations and deployment decisions for a model. The one for Claude Opus 5 is on Anthropic's main site at https://www.anthropic.com/claude-opus-5-system-card.

**What instructions does the model run under in Anthropic's own apps?** This matters when teammates formed their impression of Claude Opus 5 by chatting with it on claude.ai. The system prompt that Claude Opus 5 uses on claude.ai and the Claude apps is public. It sits in the system prompts part of the Claude Platform release notes, at https://platform.claude.com/docs/en/release-notes/system-prompts/overview#claude-opus-5.

The last two names are easy to confuse because both start with "system." The system card is the report on safety evaluations and deployment decisions, while the system prompt is the text used in claude.ai and the Claude apps.